The organization tie in Enterprise Frontier Safeguards (beta) customer-owned storage binds an Amazon S3 bucket, its name, its key, and its roles to one Anthropic organization. It forms at first use, which is any of these:

- selecting the bucket for a workspace and saving
- creating a workspace with the bucket
- in the API, the first attach request that succeeds

Treat the tie as permanent, and don't plan on another Anthropic organization using any of the four for customer-owned storage.